**Q: Surely a clause is either acceptable to us or it isn't. Escalation-flagger applies one standard to every contract, right?**

No, the standard depends on whether your company is selling or buying. The escalation-flagger skill in the commercial-legal plugin (anthropics/claude-for-legal) has Claude read the matching section, `### Sales-side playbook` or `### Purchasing-side playbook`, to judge whether a term is inside the fallbacks or triggers an automatic escalation. Its reasoning is that "a term that's fine on one side can be a hard-no on the other."

The skill also tells Claude to note the side in the drafted approval request, so the approver knows which playbook was applied.